Human Review and Access Transparency, in the beta of Anthropic's Enterprise Frontier Safeguards, pairs a question about people with a question about records. The first asks who at Anthropic reviews an organization's data, and the second asks what record the organization is given. On the review side, a small, specialized Anthropic team can look at the findings of automated safety monitoring while Anthropic Human Review is on. That setting can stay on only for a workspace on Anthropic-managed storage, and Enterprise Frontier Safeguards requires it to be off.